**Public and Private Targets Compared in the S&P Global Corp Dev Tear Sheet**

The Corporate Development (Corp Dev) template of the S&P Global plugin's tear-sheet skill, in the anthropics/financial-services repository, profiles acquisition targets of both kinds. Some of its rules depend on whether the target is public or private, and others apply to every profile.

| Aspect | Public target | Private target |
|---|---|---|
| Valuation Context with peer comps | Required, and not to be cut before the Ownership Snapshot | The requirement is stated for public companies |
| Qualitative sections | Appear alongside the required valuation content | Leaned on heavily: Business Overview, Strategic Fit, Relationships |

Peer comps are valuation and operating figures for comparable companies, set beside the target's own. The template says that a private profile's heavy reliance on qualitative sections is expected and that the result is "still highly valuable."

Several rules make no distinction between the two. The Financial Summary should show R&D and FCF conversion (free cash flow divided by EBITDA) prominently. The Ownership Snapshot, section 7, depends on data: it appears only if the tools return ownership information and is omitted if they return nothing. When present, it is a compact block covering founder/family control %, PE sponsor details and institutional concentration. The template includes it because ownership structure directly affects deal complexity and is relevant to integration considerations.

Tone is also common to both. The writing should be analytical and evaluative, not promotional, since the template describes the document as an assessment and not a pitch.